A new hire inherits the database of a construction-estimating tool in which each contractor pays for its own Claude usage. Beside every contractor's row sits an identifier she doesn't recognize, and she can't tell where it or the contractor's credentials originally came from.

Both come from one step of Linked billing, a feature of Claude Platform OAuth (a Beta Service whose endpoints and behavior can change). When the app links a customer, it performs a code exchange, and that exchange returns the customer's OAuth tokens together with a connection ID. The ID identifies a connection: the record tying the customer's Claude organization to one of the app's user profiles. So the mystery column says which record joins that contractor's Claude organization to the estimating tool's user profile, and the tokens are what the same exchange returned for calling Claude on the contractor's bill.